`anthropic_beta_telemetry_destination`, the Anthropic Terraform provider's OpenTelemetry destination resource, has a visibility limit on Claude Platform on AWS: Terraform sees only the workspaces of your own account and Region on the destination's list. An apply that replaces the destination can remove the other workspaces from the list. So can an apply that switches the `workspaces` argument between `all`, `include` and `exclude`. The plan does not show these removals.